**Q: When a skill picks between tools on its own, it should tell the user why, shouldn't it?**

It should. Transparency about choices is one of three key techniques for context-aware tool selection, Pattern 4 in Anthropic's "The Complete Guide to Building Skills for Claude." The other two are clear decision criteria and fallback options. The pattern applies when the same outcome needs different tools depending on context.

The guide's sample file-storage skill checks file type and size, then chooses among MCP connections to services or local storage:

```markdown
- Large files (>10MB): Use cloud storage MCP
- Collaborative docs: Use Notion/Docs MCP
- Code files: Use GitHub MCP
- Temporary files: Use local storage
```

After calling the appropriate tool, applying service-specific metadata and generating an access link, the skill explains to the user why that storage was chosen.